**Additional checks in sub-agent Reader Testing**

In Anthropic's doc-coauthoring skill, the sub-agent version of Reader Testing (checking a document with a fresh Claude instance that lacks the writing conversation's context) includes a step named Run Additional Checks. After testing predicted reader questions, Claude invokes a sub-agent to check the document for ambiguity, false assumptions and contradictions, and summarizes what it finds. In the following step, Report and Fix, Claude lists any specific issues, says it intends to fix them, and loops back to refinement for the problematic sections.